**`view` in `anthropic_beta_memory`**

`view` is an optional argument of the Anthropic Terraform provider's `anthropic_beta_memory` data source. It accepts "basic" or "full" and decides whether a `memory` or `memory_version` in the response carries its `content`. The default depends on the operation: retrieve operations use `full`, and list, create and update operations use `basic`. List operations run with `full` return at most 20 items per page.

```hcl
data "anthropic_beta_memory" "example" {
  memory_store_id = "memstore_..."
  memory_id       = "mem_..."
  view            = "basic"
}
```